**Can Claude Code tell me which large piece of work is worth the most money, instead of me picking tasks for it?**

That is the purpose of the `/big-bets` command. It finds and ranks large jobs, such as a new feature or a cost fix, that could make or save you the most money. Claude researches your repository or idea in a cloud session, drawing on sources such as your code, issues, git history, and the web. You then see an estimate of what each job is worth and choose which jobs Claude works on.

`/big-bets` is in public beta on some plans, requires access to auto mode, and is unavailable in organizations with the HIPAA configuration.